Kenji is building a review screen for a TypeScript agent that manages Claude Code runs hosted in the cloud. Before showing a call to a colleague, he wants to flag any that lack an ID or a payload, and so far he has been guessing the rules.

The calls use the `RemoteTrigger` tool, which manages cloud scheduled tasks. In the TypeScript Agent SDK, `RemoteTriggerInput` allows eight values for `action`:

```typescript
action:
  | "list"
  | "get"
  | "create"
  | "update"
  | "run"
  | "create_webhook_trigger"
  | "list_runs"
  | "get_run_log";
```

`trigger_id` must be present for `get`, `update`, `run` and `list_runs`. `body` must be present for `create`, `update` and `create_webhook_trigger`, and `run` may include it or leave it out. So `update` is the one action needing both fields. Kenji should also note versions: `create_webhook_trigger` requires Claude Code v2.1.225 or later, and `list_runs` and `get_run_log` require v2.1.227 or later.